A sponsor's project manager wants a checklist for confirming that a draft covers the usual reasons to keep someone out of a trial, and how many rules to expect under each.

Step 2 of the clinical-trial-protocol skill, in Anthropic's anthropics/healthcare repository, tells Claude to write 15-30 numbered exclusion criteria in Section 5.2, with a target of 60 lines. Exclusion criteria are conditions that bar a person from enrolling. They span ten categories, lettered A to J: prior therapy (3-5), active infections (2-3), pregnancy/nursing (1), intervention contraindications (3-5), cardiovascular (2-3), other comorbidities (3-5), concurrent medications (2-3), other malignancies (1-2), lab/functional (1-2) and logistical (1-2). The manager can count the draft's criteria against those ranges. The protocol's metadata marks it as a draft for planning purposes that requires IRB approval and FDA feedback.